A labeled spreadsheet uploaded as an Excel file gets a label read in Claude Enterprise Inference hooks (file checks, beta), as do Word, PowerPoint and PDF files. The same spreadsheet packed into a ZIP file lands in the group that Anthropic doesn't read Microsoft Purview labels from, alongside images and text files. The file frame sent to the AI security server then offers no label information, so the verdict has to come from its other fields, plus the file's content if the organization sends it. The `sensitivity_labels.type` value for this group is `not_applicable`.